**Decision guide: where lead-triage gets company-fit data**

Company fit is the part of a lead's score, in the lead-triage skill of Anthropic's small-business plugin, that compares the lead's industry and size with the owner's target customer. The data can come from several places, depending on what HubSpot holds.

**The lead has an associated company.** Read the company record: `name`, `industry` and `numberofemployees` (exact headcount). If `numberofemployees` is empty, use `hs_employee_range`. The skill's HubSpot reference prefers this record because the contact's own `industry` and `numemployees` are almost never populated and its `company` field is usually blank.

**The lead has no associated company at all.** Only in this case may Claude fall back to the contact-level `industry` and `numemployees`.

**No lead in the portal has a company association.** Fit then scores 5 for everyone and adds no information. If a lead-data connector is available, the skill enriches from each lead's email domain, after getting the owner's approval. Addresses at gmail, outlook, yahoo, icloud and similar personal providers are left out.

Apollo and Clay are peers for this purpose, and they differ in the calls made:

| | Clay | Apollo |
|---|---|---|
| Call per domain | `find-and-enrich-company` | `apollo_organizations_enrich` |
| Values read | Industry and employee count from the returned company data points | `industry` and `estimated_num_employees` |
| Batch option named by the skill | `find-and-enrich-list-of-contacts`, when the connector offers it for the whole set | None named |

**Neither connector is connected, or the owner declines.** The skill's fallback ordering for flat scores stands.